An insurance company's platform team still runs Claude Code on an older Opus model through its cloud provider, and one of the developers wants to know how long that can go on.

If the model is Claude Opus 4.1, there are two dates, depending on the provider. On Amazon Bedrock, Claude Opus 4.1 retires on January 8, 2027. On Vertex, it was already retired on September 14, 2026. Claude Code 2.1.353 added retirement warnings for Claude Opus 4.1, so people who use it are told inside the tool.

To move to another model, the developer runs this command in a Claude Code session and picks one:

```
/model
```